Weeks after letting Claude query Snowflake from team channels, Oliver learns that his company's account address has changed. He goes looking for the **Allowed websites** box that he filled in during setup and can't find anything with that name.

The host of the Claude Tag Snowflake connector can be edited, but the setting carries a different label afterward. Oliver follows these steps:

1. Go to **Organization settings > Claude Tag > Claude's connectors** and click **Snowflake**.
2. In the **Access from** table, open the menu on the credential's row and click **Edit**.
3. In the **Edit connection** dialog, find **Allowed hosts**, which is the **Allowed websites** setting under another name.
4. Change the host and click **Save**.

The value is the account's host, such as `yourorg-youraccount.snowflakecomputing.com`.